While pairing with a colleague on a mobile game, Kenji notices a framed note with a star appear around a code edit in her Claude Code session. He asks what produces it.

His colleague has Anthropic's Explanatory Output Style plugin installed. The plugin uses a SessionStart hook, which acts when a session begins, to inject additional context into every session. That context instructs Claude to give brief educational explanations before and after writing code, in this format:

```
`★ Insight ─────────────────────────────────────`
[2-3 key educational points]
`─────────────────────────────────────────────────`
```

Each block opens with the heading `★ Insight`, sits between horizontal lines, and holds 2-3 key educational points. To have the same instruction added to his own sessions, Kenji installs the plugin, provided he accepts the token cost of the extra instructions and output that its README warns about.